**Q: Overwriting is allowed for memory `create`, so I can let `rename` clobber its target too, correct?**

That leeway doesn't carry over. In the Claude API memory tool (`memory_20250818`), overwriting is a valid choice for `create`, but a handler should not overwrite an existing destination on `rename`, the command that moves `old_path` to `new_path`. Your client-side code should check both ends first:

- If the destination already exists, return `"Error: The destination {new_path} already exists"`.
- If the source is missing, return `"Error: The path {old_path} does not exist"`.

Suppose Claude asks to rename `/memories/draft.txt` to `/memories/final.txt` and the latter is already present:

```json
{
  "type": "tool_result",
  "tool_use_id": "toolu_01C4D5E6F7G8H9I0J1K2L3M4",
  "content": "Error: The destination /memories/final.txt already exists",
  "is_error": true
}
```